If members across an organization have lost the ability to sign in to Claude Code through Claude Console billing, check whether someone archived the Claude Code workspace. That automatically created workspace keeps Claude Code traffic separate from other API workloads and is where per-user keys are minted at sign-in. Once it is archived, which is irreversible, Console-billed sign-in is disabled for the whole organization.